**Field-path `400` errors such as `tools.0.model:` in Claude apps gateway**

A `400` from Claude apps gateway that starts with a field path, such as `tools.0.model:`, means the gateway refused that field's model or value. The rest of the message decides the fix:

- `is not in your role's availableModels allowlist`: edit that list in the `managed` policy that sets the developer's list.
- `is blocked by your role's deniedModels denylist`: edit every policy that applies.
- `is not in the operator's model allowlist`: edit `models`.
- `refused by this gateway:`: have the developer fix the request field at that path.